**Removing a plugin marketplace in Claude Code deletes its plugins' settings and data**

Taking a marketplace out of Claude Code deletes the settings and the saved data that belong to its plugins. A person about to do this is told so first, in the question that comes up before the removal. The notice about deletion was written into that `/plugin` question on November 17, 2026, when Claude Code 2.1.327 was released.